**How to write an evaluation file for the Claude Cookbook tool evaluation notebook**

The "Tool evaluation" notebook in the Claude Cookbook (September 10, 2025; Python, model `claude-sonnet-4-6`) tests tool definitions by letting agents work independently on tasks read from an evaluation file. These steps produce a file that it can load and score.

**1. Write XML, with one `<task>` element per task.** Each task needs a `<prompt>` child for the question and a `<response>` child for the expected answer:

```xml
<task>
  <prompt>What is 17 multiplied by 23?</prompt>
  <response>391</response>
</task>
```

The function `parse_evaluation_file` collects tasks with `root.findall(".//task")` and strips surrounding whitespace from both texts. A task that lacks either child is skipped.

**2. Keep the file trusted and well formed.** Parsing uses `xml.etree.ElementTree` and assumes a trusted local file. If parsing fails, the function prints the error and returns an empty list.

**3. Write expected answers in the form that the agent is told to use.** The notebook's system prompt requests a concise final answer inside `<response>` tags: a bare number for numeric results, a bare ID for IDs, and the exact text requested for names or other text. The value for an unsolvable task is `NOT_FOUND`.

**4. Check each expected answer character by character.** Scoring is an exact string comparison between the agent's extracted answer and your expected one:

```python
"score": int(response == task["response"]),
```

For the task above, `391` earns 1. Both `391.0` and `The answer is 391` earn 0, since neither string equals the expected value.